**Briefing: backups, billing and ClickPipes in the ClickHouse connector for Claude**

Running SQL is only part of what the ClickHouse connector for Claude offers. Its listing in the Claude marketplace also names three operational tasks for ClickHouse Cloud users, each carried out by talking with Claude, and each matched by tools in the connector's tool list.

*Backups.* Users can monitor the backups of their ClickHouse Cloud services. This task has the most tools of the three: `list_service_backups`, `get_service_backup_details` and `get_service_backup_configuration`. By their names, the first lists a service's backups, the second returns details of a backup, and the third returns the backup configuration.

*Billing.* Users can review their ClickHouse Cloud billing costs. The connector includes one tool with cost in its name, `get_organization_cost`, and that name ties the cost to an organization.

*ClickPipes.* Users can inspect ClickPipe configurations. Two tools refer to ClickPipes: `list_clickpipes`, in the plural, and `get_clickpipe`, in the singular.

The verbs that the listing chooses for these tasks are monitor, review and inspect. The six tool names above follow the same pattern, since each one begins with either `list_` or `get_`. Together they make up six of the thirteen tools listed for the connector; the remaining seven deal with organizations, services, databases, tables and SQL queries.